Referees in an amateur football league use an app that handles three documents: the fixture list on the league's website, a match report saved on the referee's laptop, and a thick disciplinary handbook consulted in nearly every question. The developer currently encodes all three into each request.

On the Claude API, each document suits a different source for its `document` content block. The fixture list is hosted online, so reference it by URL. The match report is local and has no URL, so send it as base64-encoded data. The handbook is large and used repeatedly, so upload it with the Files API and reference it by `file_id`, which keeps request payloads small. The upload in Python:

```python
client = anthropic.Anthropic()
with open("handbook.pdf", "rb") as f:
    file_upload = client.files.upload(file=("handbook.pdf", f, "application/pdf"))
```

On other platforms, check first which source kinds are available.